**Pre-launch checklist: is fallback credit available for this Claude workload?**

Fallback credit discounts the caching cost of retrying a refused request on a second Claude model, using a token that the refusal returns. Confirm four things before writing code that redeems the token.

☐ **The API surface is the Messages API.** No other surface offers the feature. If the workload runs on Managed Agents, stop here and plan separate handling for refused turns.

☐ **The requests don't use Resumable Messages.** Those requests take a different route: they retry on another model with their resumption token. That token yields an equal credit, so nothing is lost and no fallback credit token is involved.

☐ **The platform is covered.** Every platform below offers the feature in beta, which means sending `fallback-credit-2026-07-01` on the first request and on the retry.

| Platform | Token note |
|---|---|
| Claude API | |
| Claude Platform on AWS | |
| Amazon Bedrock | Bound to your caller identity |
| Amazon Bedrock (bedrock-runtime) | Bound to your caller identity |
| Claude Models on Google Cloud (Anthropic managed) | |
| Claude Models on Google Cloud (Google managed) | Bound to your caller identity |
| Microsoft Foundry | |

The binding to caller identity applies on Amazon Bedrock and the Google managed offering because those platforms have no workspaces.

☐ **The model is supported.** The supported IDs are `claude-sonnet-5-5`, `claude-sonnet-5-6`, `claude-opus-5`, `claude-opus-5-5`, `claude-opus-5-6`, `claude-fable-5`, `claude-fable-5-1`, `claude-fable-5-2`, `claude-mythos-5-1` and `claude-mythos-5-2`. The retry must also go to a model that is a permitted fallback.